An infrastructure-as-code assistant on Sonnet 5.5 has an eval of multi-turn sessions and a list of six candidate patches meant to stop earlier reasoning from being discarded. The engineer wants a disciplined way to decide which patches deserve to stay.

The discarded reasoning comes from preserved thinking: on Sonnet 5.5+, the Claude API drops `thinking` blocks (`drop_block`) or fails the request (`error`) when the conversation before a block no longer matches its `signature`. Once a project has an eval, the fixing step of `/claude-api preserved-thinking-migration` runs as a hill-climb, and the `hillclimb` subcommand is the loop to use.

The metric is the drop count. Each round makes one change, measures it, and then keeps or reverts it. The six patches become six rounds, and each result belongs to exactly one patch.